**HR's system disabled the user, yet his Claude tab still answers. Why?**

*Our Claude Enterprise organization requires single sign-on, so I expected the disabled identity provider account to cut him off instantly.*

Disabling an account in the identity provider might not end Claude sessions that were already open, which would explain the working tab. To close that gap, follow this order:

1. Sign the person out of your identity provider.
2. Sign them out of Claude, for example with the Admin API's beta `POST /v1/organizations/users/{user_id}/sign_out` request.
3. Remove them from the organization or disable their identity provider account.

The identity provider comes first because a live session there can be used to sign in to Claude again. The last step matters because a Claude sign-out does not prevent new sign-ins.